**If my Claude Code session falls under the February 16, 2027 plan mode change, will every command need my approval?**

No. In affected sessions on v2.1.348 or later, such as those on Amazon Bedrock or a Claude apps gateway, you're asked about the shell commands that the auto mode classifier would otherwise have reviewed. Two groups can still run with no permission prompt: commands in the built-in read-only set and commands that an allow rule approves.

The outcome differs if you enter plan mode from `dontAsk`, the permission mode that denies anything that would prompt. Claude Code then denies the commands needing approval instead of asking you.